Port IO, the Claude marketplace plugin for Port's context lake and software catalog, pairs a list tool with an upsert tool for four Port object types. Blueprints have `list_blueprints` and `upsert_blueprint`. Entities have `list_entities` and `upsert_entity`. Scorecards have `list_scorecards` and `upsert_scorecard`. Actions have `list_actions` and `upsert_action`. These pairs account for eight of the plugin's 12 tools.